**Q: We have far too many model outputs to check by hand, and someone said Claude could mark them for us. What do I give it, and should I ask for a score out of ten?**

The method described in the evaluation answers of the Claude Cookbook guide "Retrieval augmented generation" (July 2, 2024) ends in a binary result instead of a scale. To use an LLM such as Claude as a grader, send it two things together: a detailed rubric, which is the set of criteria an output should meet, and the output to be graded. Instruct it to evaluate the output against the rubric. Then have it return either "correct" or "incorrect" as its final result.